**Anthropic Trust Center**

The Anthropic Trust Center, at https://trust.anthropic.com, is where Anthropic makes its certifications and compliance reports available. It is relevant to organizations deploying Claude Desktop on third-party (3P) mode, in which inference runs through a customer-configured provider. The Trust Center also offers security architecture, threat-model and data-flow documentation for Claude Desktop and Claude Desktop on 3P.